# Reference card: what the `ant` session loop does with each event type

A shell loop built on the Anthropic CLI (`ant` 2.14.1 or later, plus `jq`) reads a Managed Agents session's events one JSON line at a time. The stream is already open on descriptor `$stream`, transformed so each line carries `type`, `text` and `err` (taken from `error.message`). The conversation starts with a YAML body passed on stdin:

```sh
ant beta:sessions:events send --session-id "$SID" > /dev/null <<'YAML'
events:
  - type: user.message
    content:
      - type: text
        text: Summarize the repo README
YAML

while IFS= read -r -u "$stream" event; do
  case $(jq -r .type <<<"$event") in
    session.status_idle|session.status_terminated) break ;;
    session.error) printf '\n[Error: %s]\n' "$(jq -r '.err // "unknown"' <<<"$event")" ;;
    agent.message) jq -r '.text // empty' <<<"$event" ;;
  esac
done
```

| Event type | Action | Note |
|---|---|---|
| `agent.message` | Print the text | This is the agent's reply. |
| `session.error` | Print the message and continue | The session may retry, so leaving here could hide what follows. |
| `session.status_idle` | Break | The first idle ends the loop, whatever its reason. |
| `session.status_terminated` | Break | The loop ends. |

An idle status does not always mean the task is complete. With `stop_reason.type: requires_action`, the session is waiting on the user, for example because a tool call is paused for approval. The loop exits anyway, and `ant beta:sessions connect` is the way to answer that call.

No branch handles `agent.tool_use` or `agent.custom_tool_use`. Reacting to those events, recovering from disconnects and deduplicating against `events.list` are jobs for the SDK in application code; this loop serves exploration and demos.